**Questions and answers: how three Miro employees came to use Claude Cowork**

These answers draw on Anthropic's interviews with Nicole Judson, Kate Hostetler and Betty Woods of Miro about Claude Cowork, in which Claude completes tasks autonomously for non-technical knowledge workers.

*What prompted Judson to try it?*
The Influencer Marketing Manager came across a LinkedIn post by a creator marketing leader, who used Cowork to take a first pass on influencer scripts against a brief.

*What problem did Hostetler have beforehand?*
The Senior Product Marketing Manager said collecting, reconciling and distributing context from Slack threads, meeting notes, emails, docs and Miro boards took more of her time than thinking. Her early automations mostly stayed locked to her, since she found Claude Code's learning curve steeper and the terminal intimidating. She said Cowork, being collaborative and more approachable, closed the gap.

*Did it match her expectations?*
Partly. It produced drafts, dashboards and briefs as she had anticipated. The surprise was how much use went to thinking: she brings it half-formed problems so that it can test her logic, point out omissions and push back.

*How does Woods prompt it?*
About 80% of the time, the Scaled Success Lead for Global Programs treats it as a thought partner, with input such as: "Here's the problem I'm trying to solve, and here's what I'm thinking. What do you recommend?" Her Cowork project stores team strategy, connections to specific OKRs (objectives and key results), and her styles for Slack, email and LinkedIn. She said the output is usable immediately, with refinement mostly limited to specific messages.

*What else has Woods built?*
She created skills that extract coaching themes and wins from internal and external meetings for performance reviews, and she described Cowork as her career coach.